A researcher studying rare cell populations risks losing very rare marker genes if rarely detected genes are cut too aggressively. A cutoff of 10 cells per gene is suggested for that case, in place of the usual 20. Under the usual setting, genes seen in fewer than 20 cells are dropped after cell filtering, a level meant to cut noise while keeping information. Both numbers come from `scverse_qc_guidelines.md`, the reference file of the single-cell-rna-qc skill in Anthropic's bio-research plugin (knowledge-work-plugins repository).